For interacting with Sentry from the command line, the Claude plugin marketplace offers a plugin made up of skills on how to use Sentry's command-line interface. That plugin carries the same name as the tool it covers, Sentry CLI, and its marketplace page is at https://claude.com/marketplace/plugins/sentry-cli, where an "Add to Claude" link appears.